Clicking "Sign in with Claude" sends the user to the application's own back end, where a route begins the sign-in. The attribute that makes this connection is the `href` on the Claude sign-in button's anchor element. In Anthropic's sample for Claude Platform OAuth, which is a Beta Service, that route is `/auth/claude`, and the opening tag reads:

```html
<a class="claude-button" href="/auth/claude">
```